**`disableMobileSimulatorTools` and `disableRemotePreviewScripts`**

Both of these Claude Code settings restrict the desktop app, and both have `Managed` scope, so only the settings an organization deploys can hold them. `disableMobileSimulatorTools` blocks Claude's tools in the desktop iOS Simulator pane. `disableRemotePreviewScripts` turns off scripts in HTML files that developers open in the desktop app's SSH and WSL sessions.